**I grouped Claude user activity by team, added up the rows, and got more than the org total. I assumed each person lands in exactly one group.**

That assumption doesn't hold. On the Claude API's beta List User Activity endpoint (Claude Enterprise, `read:analytics` key), grouping by `rbac_group_id` attributes a user to every RBAC (role-based access control) group they held at any point during each covered UTC day. Grouped rows are therefore not an exclusive partition, and they can sum above org-level totals.

```
GET /v1/organizations/analytics/users?date=2026-03-02&group_by[]=rbac_group_id
```

This is the only grouping the endpoint supports. Rows are already per member, so `rbac_group_id` aggregates them per group and adds the group value as a field. An unsupported dimension returns a 400, and grouping can't be combined with a `project_id` filter.